**`"autoUpdate": true` in Claude Code managed settings**

`autoUpdate` is a setting that an admin places on a plugin marketplace's `extraKnownMarketplaces` entry in Claude Code managed settings:

```json
"autoUpdate": true
```

With this value, background auto-update (the unattended refresh of marketplaces and installed plugins after a session starts) is on for that marketplace for everyone who receives those managed settings. The line belongs in managed settings and not in the catalog, because `marketplace.json` has no field that turns auto-update on.